# Decision guide: which fix matches a "proxy refused the connection" error in Claude Code

Use this guide when Claude Code fails to read an artifact through the proxy set in `HTTPS_PROXY` or a related variable, and the message says that the proxy refused the connection. Start with what the message shows as the status.

| The message shows | What happened at the proxy | Next step |
| :- | :- | :- |
| `HTTP 407` | It requires credentials that it never got | Put the credentials in the proxy URL (basic authentication) |
| `HTTP 403` | It refuses to tunnel to `*.frame.claudeusercontent.com`, where artifact content comes from | Ask whoever runs the proxy to allow that host |
| Any other status, such as `HTTP 502` | It had its own reason for not opening the tunnel, such as being unable to reach the host | Find the status in the proxy's logs |
| `unreadable reply`, or other text ending in `readable reply` | The server at the proxy address sent back no HTTP status line | Confirm that the address is an HTTP proxy and that the proxy is running |

Next, find out whether the whole proxy setup is broken or only the artifact host is refused. Review the address and credentials in the proxy variable. Then, from the shell in which you start Claude Code, run this probe with your own proxy URL in place of the example:

```bash
curl -x http://proxy.example.com:8080 -I https://api.anthropic.com
```

In Windows PowerShell the command name is `curl.exe`.

A probe that fails in the same way points to the proxy setup, so repair that before anything else. A probe that succeeds shows that the refusal applies specifically to the artifact host.